`efs-2026-10-01` is the beta value for Enterprise Frontier Safeguards (EFS) requests on Claude Platform. The Anthropic SDKs for Python, TypeScript, C#, Go, Java, PHP, Ruby and Rust send it automatically, as `anthropic-beta: efs-2026-10-01`, on External Storage requests, which concern Anthropic's record of your bucket. They leave it off workspace requests that set `inference_data_privacy`. The attach and detach requests for customer-owned storage on Google Cloud Storage are of that kind, so pass `efs-2026-10-01` to the SDK yourself on them.